After twenty minutes of scrolling through the tenant's list of registered applications, a developer at a crossword publisher still cannot find the identity that Azure assigned to the clue-checking service. Anthropic's access rule is waiting for its ID.

The search is in the wrong place. A managed identity has only a service principal in Microsoft Entra ID and no app registration. For Workload Identity Federation with the Claude API, the value to collect is the identity's **Object (principal) ID**, a GUID. It is shown on the Azure resource's **Identity** page. For a user-assigned identity, it is on the **Overview** page of the managed identity resource.

This GUID appears in the issued token as both the `sub` and the `oid` claim. The Anthropic federation rule, which matches the token's claims, matches on it to authorize that one managed identity.